An SDK change can break users without altering a single signature or failing any check, as long as it changes runtime behavior they could rely on. For that reason, a disabled new feature must leave the SDK's requests, its responses and its errors exactly as they were earlier, and implicit behavior that is newly introduced must ship with an off switch. Contributors to `anthropic-sdk-typescript` find these requirements in the repository's `CLAUDE.md`, which treats runtime behavior as the library's contract.